**HubSpot ignores capitalization when it checks for duplicate contacts, right? An email is an email.**

Not according to the gotchas reference for `crm-autopilot`, the CRM skill in Anthropic's small-business plugin. It states that HubSpot dedupes contacts on exact email match, so `Sarah.Lin@acme.com` and `sarah.lin@acme.com` are treated as two distinct addresses. If the owner already created a contact under the lowercase version and a search uses the capitalized one, the search finds nothing, a new contact gets created, and a silent duplicate appears next to the owner's original. The reference lists this among the skill's likeliest sources of bad data, and says that such a duplicate destroys the owner's trust in the skill.